The head of research at a pension fund oversees four colleagues with different needs. One follows benchmarks, one measures how risky the portfolio is, one writes about environmental exposure, and one covers unlisted holdings. He asks whether a single link between MSCI and Claude reaches all of these subjects.

The MSCI Connector for Claude is meant to span them. MSCI's listing in the Claude marketplace describes it this way: "Entitlement-based access to our proprietary data and analytics spanning index, portfolio risk, sustainability, climate and private assets research." The five named areas line up with the work of his four colleagues. The condition comes in the first word. According to MSCI, access is entitlement-based, meaning that it depends on what the user is entitled to, and the data and analytics are MSCI's own. The connector is added through the "Add to Claude" link at claude.com/marketplace/plugins/msci.